# Worked example: choosing a Claude model for 10,000 insurance claims

Suppose a claims adjudication agent on the Claude API must get every claim in a ten-claim eval right, and you want the lowest bill for 10,000 tasks. The Claude Cookbook cost optimization guide (August 9, 2026) measured this, with two trials per configuration and prompt caching on. Effort is the setting that scales how many thinking and tool-use tokens a model spends.

| Configuration | Passes (trial 1, 2) | $ per 10k tasks (trial 1, 2) |
|---|---|---|
| Opus, high | 10/10, 10/10 | $1,498, $1,512 |
| Opus, medium | 10/10, 10/10 | $1,367, $1,370 |
| Opus, low | 10/10, 10/10 | $1,206, $1,205 |
| Sonnet, high | 10/10, 10/10 | $526, $548 |
| Sonnet, medium | 10/10, 10/10 | $500, $494 |
| Sonnet, low | 9/10, 8/10 | $484, $519 |
| Haiku | 7/10, 4/10 | $200, $189 |

**Lower effort first.** Staying on Opus, cost per task fell from about $0.15 at high to about $0.137 at medium and about $0.12 at low, with no misses.

**Drop a tier.** Sonnet kept a perfect score at high and medium effort. The first failures appeared at Sonnet low.

**Reject what fails the bar.** Haiku had the lowest price, about $0.02 per task, but it passed 11 of 20 attempts. A 55% pass rate made it underpowered for this task.

**Pick the cheapest passing row.** Sonnet at medium effort held 10/10 for about $0.05 per task. That came to roughly $500 per 10,000 tasks, against roughly $1,500 for the Opus high-effort baseline.

These figures describe that eval and the models the guide ran on that date. Another workload needs its own measurements.